**Asking before GitHub MCP tools change a repository**

To get an `ask` decision on GitHub MCP tool calls that can change a repository, while leaving read-only calls and existing denials untouched, a Claude Code mod filters on the `mcp__github__` name prefix with a regular expression and tests `e.isReadOnly` (Claude Code v2.1.304 or later) in the hook body. The JavaScript hook is registered on `tool.check`:

```javascript
on('tool.check', { tool: /^mcp__github__/ }, async ($, e, next) => {
  const decided = await next(e)
  if (e.isReadOnly || decided.decision === 'deny') return decided
  return { decision: 'ask', reason: 'This tool can change the GitHub repository' }
})
```